Claude Tag, Claude working in a Slack workspace, reads private channels and DMs only from inside them. When you add Claude to a private channel, it can work in that channel. Adding it doesn't open the channel up elsewhere, though: from any other channel or any DM, the private channel remains unreadable to Claude. A task that needs the private channel's messages has to be handed to Claude within that channel.